Running an MCP App's server on a developer's own machine leads to two outcomes for websites framed in the view. As a local server, its embedded site origins are blocked by Claude. Reached through a tunnel URL, the same server is classed as a custom connector, the type that a user adds to Claude by URL. Claude blocks origins in one more case too: a directory connector with a Community listing in the Connectors Directory.